Results from an agent's analysis of greenhouse sensor readings need to end up on the farm's own server, where a PHP cron job picks them up. For now, the developer asks the agent to paste the whole file into its reply and copies the text from there.

A file that belongs to a Claude Managed Agents session can be fetched directly. In the Claude PHP SDK, list the session's files through the beta files API, download one by its ID, and write the content with ordinary PHP:

```php
$files = $client->beta->files->list(
    scopeID: $session->id,
    betas: ['managed-agents-2026-04-01'],
);
$content = $client->beta->files->download($files->data[0]->id);
file_put_contents('output.txt', $content);
```

Here `download()` receives the ID of the first file in the list. The returned `$content` is passed straight to `file_put_contents()`, which saves it to disk as `output.txt`.